A venture investor meets a startup in a niche he barely knows. He needs to work out how large the market might be and whether the founders are the right people, and no single document holds either answer. Anthropic's guide "The AI investment firm" describes how Claude is used for open questions like these, and it gives sizing a market and assessing a founding team as its two examples. An agent breaks the question into subquestions, searches independent sources for evidence, and returns either a cited report or a diligence checklist with findings. Diligence here means the investigation done before an investment. For the investor, the result could be a cited report on market size or a checklist with findings on the founding team.